**Q: When the ip-legal plugin finishes screening one of our engineers' invention disclosures, what kind of bottom line do I get? A score?**

You get one of three named verdicts. The `invention-intake` skill in Anthropic's claude-for-legal repository closes its screen with PURSUE, INVESTIGATE or DECLINE. PURSUE means scheduling a prior-art search and attorney review. INVESTIGATE means that more information is needed on a specific open item. DECLINE comes with the concrete reason stated. None of the three is a statement that the invention is patentable, and the skill tells Claude never to use that word as a conclusion. PURSUE only moves the disclosure on to the search and the attorney.